If a Claude API response contains three independent tool calls and the application executes them in a sequential loop, the user still waits for all three tools in turn. The wait shrinks only when the code starts them together and sends all their results back in one user message, ahead of any text in that message. Both steps are required to get the latency benefit of parallel tool use.